**jq's `// empty` in Claude Code status line scripts**

`// empty` is a jq fallback that lets a Claude Code status line script read a field that might not be in the session JSON and handle its absence gracefully. It suits `rate_limits`, which appears only for claude.ai Pro, Max and Ultra subscribers or behind a Claude apps gateway with a spend limit, only after the first API response, and whose windows can each be missing.

```bash
jq -r '.rate_limits.five_hour.used_percentage // empty'
```